AI Fluency for Scientists (beta), a Claude Academy course, lists three abilities that learners should have by the end. The first is getting help with the analysis of sensitive data without sharing the data itself. The second is asking for answers that can be checked, with the code, assumptions and sources shown. The third is handing off a whole workflow to an AI and testing whether the result can be trusted.